Before trying to connect Claude to a private MCP server locally, check the machine and the account. The machine needs outbound internet access, Docker and Docker Compose. It also needs OpenSSL at version 1.1.1 or newer, which macOS and most Linux distributions already include; Windows users install it themselves and put the `openssl` binary on the `PATH`. The account needs a Claude Console role with permission to manage tunnels. These are the prerequisites of the quickstart for MCP tunnels, a research preview on Claude Platform.